Placed inside the advisor tool definition, `max_tokens` limits the advisor model's output for each call in the Claude API's beta advisor tool. The advisor is the higher-intelligence model that gives planning guidance to the executor model. Thinking and text both count toward this optional limit.

```json
{"type": "advisor_20260301", "name": "advisor", "model": "claude-opus-5-5", "max_tokens": 2048}
```

A call that reaches the cap produces a result block carrying `stop_reason: "max_tokens"`, and the advice passed to the executor has a truncation note appended to it.